**"Progress update": two meanings on Claude Platform**

"Progress update" names two different things in the Claude Platform documentation. In the context of async tools, it is a late result with `running` status that the application sends to give Claude output while work continues. In the material that lists the models and `thinking.display` settings affecting text written before tool calls, it refers to a note that Claude itself writes. The author distinguishes them: the application produces the first kind, and Claude produces the second.